**We're using a PAT to publish to the MCP Registry from GitHub Actions. I'll just add it as a repo secret, right?**

Avoid a plain repository secret. Source `MCP_GITHUB_TOKEN` from a protected GitHub Environment, and restrict that environment to your default branch / release tags. The example PAT (personal access token) workflow names the environment `mcp-registry-publish` and grants only `contents: read`:

```yaml
jobs:
  publish:
    runs-on: ubuntu-latest
    environment: mcp-registry-publish
    permissions:
      contents: read
```

The login step passes the token to the `mcp-publisher` tool:

```yaml
- name: Authenticate to MCP Registry
  run: ./mcp-publisher login github --token ${{ secrets.MCP_GITHUB_TOKEN }}
```

OIDC authentication, via `./mcp-publisher login github-oidc` with the `id-token: write` permission, remains the recommended method. The MCP Registry is currently in preview.